**Q: I've used the Compliance API and Analytics API with Claude Enterprise. What's the equivalent for monitoring Claude Desktop when inference goes through our own provider?**

The main tool is OpenTelemetry export. For Claude Desktop on third-party (3P), many capabilities of the Compliance API and Analytics API can be achieved by exporting OpenTelemetry data to a collector that you run yourself. That covers many of their capabilities, which is not a promise of every one. There is a further option if your organization is managed from the Enterprise Admin Console: you can turn on the Compliance API and read administrator activity from its Activity Feed.